**An imported server fails or ignores a limit**

When a local MCP server doesn't work after a move to a new device, or runs without a limit its user had configured, empty environment variables are one possible cause. A Claude Desktop on third-party (3P) export does not include the values of these servers' variables, so they stay blank until the user fills them in. The old device still holds them, in its copy of the same config file, so the user can look them up there and enter them on the new device.